`anthropic-ratelimit-tokens-remaining` is one of Anthropic's standard rate limit headers, and Claude in Microsoft Foundry does not send it. Manage rate limiting on Foundry through Azure's monitoring tools instead. The full set of nine headers left out of Foundry responses is:

```text
anthropic-ratelimit-tokens-limit
anthropic-ratelimit-tokens-remaining
anthropic-ratelimit-tokens-reset
anthropic-ratelimit-input-tokens-limit
anthropic-ratelimit-input-tokens-remaining
anthropic-ratelimit-input-tokens-reset
anthropic-ratelimit-output-tokens-limit
anthropic-ratelimit-output-tokens-remaining
anthropic-ratelimit-output-tokens-reset
```